**The `chan_` prefix and the project URL**

`chan_` begins the ID of a claude.ai project in the new projects experience, where a project is one ongoing conversation in which Claude coordinates related work. Anyone who can open the project can read the ID in its claude.ai URL: it follows `/project/` and ends before any question mark. The Claude Enterprise project tag endpoints (Admin API, beta) accept it in the position where a classic project's `claude_proj_` ID goes.